Console Admin API key creation on Claude Platform involves no scope selection, and it is how an organization admin obtains a credential for the beta Safety Cases API. While that API is available to the organization, each newly created key of this type is granted access. Keep the set of people who can create and hold such keys small, and delete any that are not needed. Two groups are excluded: keys made before the API became available, which never gain access, and keys belonging to a test organization.